Several sessions of a paused agent have sat untouched for days on a self-hosted Claude Managed Agents server, and their `/workspace` files need to survive the unpause. Their idle time has to be reset, and the job is done as an administrator. It covers each session that is idle or `paused`, it begins only after the agent reports `paused`, and it happens directly ahead of unpausing. The mechanism is an ordinary update session request that alters nothing, which in the Python SDK is `client.beta.sessions.update(session.id)`.